**`API_TIMEOUT_MS` set to `0`**

`API_TIMEOUT_MS=0` turns off Claude Code's request timeout, but other limits stay active. The first-byte deadline (the wait for the first response byte of a streaming request) and the body idle timeout (a limit on time without data) don't turn off, so a streaming request still runs under whichever of them apply to your connection. A non-streaming attempt keeps its 300-second limit in a local session and can still end with `Request timed out`.